**Q: I've written my first Claude Code slash command and it works with normal input. What odd arguments should I try to break it with?**

The testing-strategies reference of the command-development skill (plugin-dev plugin, GitHub repository anthropics/claude-plugins-official) starts its edge-case tests with empty arguments. In these examples, `/cmd` stands for your command's name:

```bash
> /cmd ""
> /cmd '' ''
```

It then recommends arguments with special characters: spaces, dashes, underscores, slashes, and quotes nested inside other quotes.

```bash
> /cmd "arg with spaces"
> /cmd arg-with-dashes
> /cmd arg_with_underscores
> /cmd arg/with/slashes
> /cmd 'arg with "quotes"'
```

The first empty case passes one empty string, and the second passes two. The last special-character case puts double quotes inside a single-quoted argument.